Before recommending a website-building add-on to the small shops she advises, a business consultant wants to know which actions it actually gives Claude.

Instant Website by WeInc, a plugin in the Claude marketplace, provides eight tools. instant_website makes the site, and publish_website puts it live. read_website and edit_website are for changing the words. check_domain checks whether a name is free, and connect_domain lets a user use a domain they already own, which is part of a paid WeInc plan. The remaining two are my_websites and website_details. Making and publishing are separate tools, which matches how WeInc describes the process: the user sees a private preview in the chat first, and nothing goes public until they say yes.